**Install as app (beta)**

Install as app is an organization setting on Claude Team and Enterprise plans, found in Organization settings > Artifacts. With it on, users can install Claude artifacts as apps. The setting requires Artifacts to be turned on for the organization. Its default depends on the plan: on for Team and off for Enterprise. Organizations with CMEK or organization-wide zero data retention, and some K-12 organizations, start with it off, and those with HIPAA-ready configurations or a hybrid deployment can't turn it on.